**I'm wiring up a form that books Zoom calls for a specific date and time. What fields does the Zoom plugin's example send for that?**

For a fixed date and time, the Zoom plugin for Claude (anthropics/knowledge-work-plugins) uses a scheduled meeting, marked `"type": 2`. Its rest-api skill example posts to `https://api.zoom.us/v2/users/me/meetings` with `topic`, `start_time`, `duration`, `timezone`, `agenda` and `settings`. The `start_time` is a timestamp in the form `2025-03-15T10:00:00Z`, and `timezone` takes a value such as `America/New_York`. Here is the body with the settings shortened to one entry:

```json
{
  "topic": "Q1 Planning Meeting",
  "type": 2,
  "start_time": "2025-03-15T10:00:00Z",
  "duration": 60,
  "timezone": "America/New_York",
  "agenda": "Discuss Q1 goals and milestones",
  "settings": {
    "waiting_room": true
  }
}
```